**Claude Duet after a paid plan ends**

Claude Duet can't be opened after a user's paid Claude plan ends, and its scheduled tasks are put on hold. Anthropic keeps the Claude Duet data, so it's there if the user resubscribes. A user who doesn't want Anthropic to keep that data needs to delete their Claude Duet data before the plan ends.